**What should I expect in `expiresAt` for a Claude Files API file that never expires? Our older PHP code still sends the beta header, if that matters.**

It does matter. In the Anthropic PHP SDK, `expiresAt` is the property on a file object that holds its expiry time, and it is `null` for a file with no expiry. Requests that send the old `files-api-2025-04-14` beta header behave differently: they get the field back only when an expiry is set.

The Files API is out of beta, so use `$client->files` with no beta header (SDK 0.43.0 or later). Read the property with the nullsafe operator so that a file without an expiry doesn't break your code:

```php
echo $file->expiresAt?->format(DATE_ATOM), "\n";
```

Here `$file` is the object returned by `$client->files->upload()`.